# The stated limits of the litigation cold-start interview

The `cold-start-interview` skill sets up the litigation-legal plugin in Anthropic's claude-for-legal repository. It questions a lawyer about role, side, risk calibration and house style, then writes the answers to a practice profile. Its instructions end with a list titled "What this skill does not do", which has four items.

The first concerns authorship. The skill does not decide the framework for the user. In its words, "Defaults are starting points; the user's judgment is the actual content."

The second concerns missing answers. Claude is told not to pretend that gaps are absent. Where a lawyer has no figure to give, the profile should carry the marker `[PLACEHOLDER]`, because leaving the marker honestly is better than inventing a threshold.

The third governs the conversation itself. Claude is instructed not to fight the user. When someone replies "I don't have that yet," the direction is to note it and move on.

The fourth limits what Claude reads. It is not to open the user's personal `~/CLAUDE.md`, or any other ambient context, without asking. That personal file is distinct from the practice profile, which shares the filename `CLAUDE.md` but sits in the plugin's own configuration directory.

The second and third items meet in a common case. If an in-house lawyer says there is no reporting threshold yet, the skill would have Claude record the gap, leave `[PLACEHOLDER]` in the profile and continue, without pressing for a number or supplying one.